**Q: Our build pipeline minifies everything before release. Can we commit that output in the plugin we submit to the Claude plugin directory?**

Commit the readable source instead. After you submit, the Claude plugin directory runs a security scan that looks for undisclosed behavior such as running hidden code, sending data elsewhere, or changing Claude's permission settings. Code that this scan can't read is held for a reviewer, so compiled, packed, or minified code is the wrong thing to put in the plugin folder.

The scan runs on each new commit that the directory picks up from the branch or tag it follows, so keep the source readable in updates too. Pair it with a README that describes everything the plugin runs, sends, or fetches.